The old CA fingerprint is the first thing you print and record when replacing a certificate authority (CA) that setup created for a Claude Enterprise MCP tunnel. An interrupted replacement continues with that record. If setup stopped because the tunnel reached its limit of two certificates, don't begin the procedure again. Make room for one more CA, then continue at the **Run setup** step with the old fingerprint from your records.